A meal-kit company splits its supply-ordering agent into tiers: an Opus model plans, a Sonnet model negotiates substitutions, and a Haiku model handles lookups. Each tier should know how many tokens remain for its job and finish cleanly. Task budgets, a beta and advisory Messages API feature set in `output_config.task_budget` with the `task-budgets-2026-03-13` header, give that countdown, but only on listed models. In the Sonnet family those are Claude Sonnet 5.6 and Claude Sonnet 5.5, and Claude Haiku 5.5 is the sole Haiku entry. On the Claude API, the Opus tier can use Claude Opus 5.6, 5.5, 5, 4.8 or 4.7. Any tier pinned to another Sonnet or Haiku version should move to a listed one. Each budget's `total` must be at least 20,000 tokens, or the request returns a 400 error.